**Restoring Claude work on a replacement computer**

Omar, a field technician, is swapping a controller's aging Windows laptop and has a spare Mac on the shelf. The controller uses Claude Desktop on 3P, the desktop app on the company's own cloud provider, and wants her projects and sessions on the new machine.

A session export, the unencrypted zip file of a user's Claude Desktop data, can be loaded on another device through the import wizard at Settings > Import & export. The conditions are specific. The second device must have the same operating system and the same organization, and both devices need Claude Desktop 4.23118.0 or later. The import also isn't possible if an admin limits import to specific organizations with `allowedOrganizationUuids`.

The Mac doesn't qualify, so Omar issues another Windows laptop and checks the app version on both.